**Triple-checked the spelling of the model ID. Still 404 from the Claude API. What else is left?**

Three causes remain once a typo is ruled out. First, the ID may belong to a retired model. Second, the model may exist but not be available to your organization, which the Claude API reports with the same `not_found_error` that it uses for a nonexistent model, with a message starting `model: <id>`. Third, the model may not be the problem at all, because calling an invalid API endpoint also returns 404 Not Found. Check the path your code is requesting, then call `GET /v1/models` to see whether the model is among those your organization can use. A 404 is not retryable, so resending the same request won't help.